**Combining CLAUDE.md exclusions from several Claude Code settings layers**

Exclusions for CLAUDE.md instruction files can come from four places in Claude Code: managed policy, local, project, and user settings. A list in one layer does not replace a list in another, because the arrays are merged. A developer's local patterns therefore join whatever the project already lists. Every entry is a glob compared with a file's absolute path, for example `/home/user/monorepo/other-team/.claude/rules/**`. The setting that holds these arrays is `claudeMdExcludes`, which cannot remove a managed CLAUDE.md.